Weeks after a forecast, an epidemiologist wants to know exactly when a trial's registry entry was retrieved and where the copy is kept.

Clinical Trial Forecast, a skill in Anthropic's anthropics/life-sciences repository, has each fetched registry record written to raw/ctgov/<NCT>.json, where <NCT> is the trial's id. The file follows the trial_record shape defined in reference/schemas.json. Its fetched_at value comes from this command, run right after the fetch:

```
date -u +%Y-%m-%dT%H:%M:%SZ
```

That field gives her the retrieval time. She may also find the data in the registry's own layout, because the skill permits a fetched API v2 study object to be saved unchanged as the file's "trial" value instead. The skill's tools convert it.